**What a pilot run can tell you**

A pilot is the first, usually small, execution of an eval for a Claude app: a handful of inputs sent through the real runner and grader. It comes before the paid full run, alongside a short audit of the runner and grader. That audit costs minutes and catches most wiring bugs, each of which would otherwise waste a complete pass. One of its checks is to provoke an API error deliberately and verify that the runner logs it as `status: error`. A runner that writes `grade: 0` there has confused an outage with a bad answer.

The pilot also shows the noise floor, meaning how far scores move when nothing in the app has changed. Set that figure beside the improvement you hope a new prompt, tool or model will bring, and do so before paying for the full run.

Cost is the pilot's other product. When someone asks what the eval will cost or sets a budget, the estimate comes from the `usage` data that the pilot recorded and from nothing else. Surveys of historical logs and dataset medians look convenient, but they routinely miss by 2-4×. They don't reflect the mode flags, the cache state, the number of agentic turns or the retries of the eval as it really runs.

An estimate built this way is tied to the case count and rep count (repetitions per case) in its formula. Changing either one calls for a new estimate and a new approval. Once the full run has finished, the projection is obsolete, and the measured cost replaces it wherever it was written down.